# Choosing how to get your bearings in Claude Code

Claude Code has several features for finding out where a session stands, and each answers a different question.

**You want to ask about something Claude already knows.** Use `/btw`, which poses a side question without adding to the conversation history. In the terminal, the answer appears in an overlay. In the chat panel of the VS Code extension, `/btw` opens a side question panel instead, and follow-up questions go into that panel. The panel needs extension v2.1.227 or later. Questions asked there build up a thread that is still present after a window reload. Claude Code holds on to the newest 20 exchanges and expires stored threads on the `cleanupPeriodDays` schedule, provided it can safely determine the retention period. The trash icon in the panel empties a thread.

**You want to see Claude's plan.** Look at the task list, the to-do checklist that Claude writes for itself when planning multi-step work. Each item carries an indicator for pending, in progress, or complete.

**You want to see what is executing.** Run `/tasks`. This background-task view shows running shells and subagents, and it is separate from the task list.

**You want a summary of the session.** Run `/recap`, which produces one on demand. You have to ask for it yourself. If `/recap` reaches the session inside a message relayed from a Slack, Teams, or project thread, or inside a prompt sent by a cloud scheduled task, the result is a notice and no recap.

| Question | Feature |
| :- | :- |
| What was that config file called? | `/btw` |
| Which steps remain? | Task list |
| Which shells and subagents are running? | `/tasks` |
| What has happened so far? | `/recap` |